**Q: Can I remove one user's spending cap in Claude Enterprise programmatically, or can the API only set caps?**

It does both. In the Spend Limits API, an Enterprise Admin API key with `write:spend_limits` can set a per-user spend limit or clear it. The same scope approves or denies the increase requests that members submit.

To check which limit applies to that member, or to see pending increase requests before deciding on them, the key needs `read:spend_limits`. The write scope doesn't cover those read endpoints, so a tool that inspects and then changes limits should carry both scopes.